**`id` of an External Storage item**

In the `anthropic_beta_external_storages` data source of the Anthropic Terraform provider, `id` is the External Storage ID, and it starts with `estrg_`. One case differs: through Claude Platform on AWS, storage whose `provider_config.type` is `aws` uses its bucket ARN as its ID. In that ARN, `<partition>` is the partition of the bucket's region.

```
arn:<partition>:s3:::<bucket_name>
```